The tres-cost-basis skill in the TRES Finance plugin for Claude Code explains why an asset can hold a balance yet have no calculated cost basis. By its account, the usual causes are missing fiat values (no price in a currency such as USD), no transactions, or an asset that is unverified or spam. Claude is told to list these assets separately under a clear heading, showing Asset, Wallet, Holdings and a note on the likely cause, such as spam token, NFT or missing fiat.